# Troubleshooting Sign in with Claude

These entries cover Sign in with Claude, the beta feature that signs an app's users in through `auth.claude.com`.

## The callback handler can't find the stored sign-in values

Before redirecting, the back end stores `state`, `nonce` and the PKCE code verifier (the random value whose hash went into the authorization URL) with the browser session. A cookie ties them to the browser, and that cookie must arrive on the redirect from `auth.claude.com`. Look at its `SameSite` attribute: it needs `Lax`. There is no need to loosen the main session cookie. Keep that one `Strict` and give the sign-in a cookie of its own.

## The app isn't authenticating to `auth.claude.com`

Compare the fields that you send with the kind of client that you have.

- **Client assertion:** send the short-lived JWT from your identity provider as `client_assertion`, and set `client_assertion_type` to `urn:ietf:params:oauth:client-assertion-type:jwt-bearer`. Then open the app's **Client authentication** tab and confirm that the JWT's `aud` claim is the **Expected audience** shown there.
- **Client secret:** the request should carry `client_secret` where the two assertion fields would otherwise be.
- **Public client:** there is no assertion to send, so neither `client_assertion` nor `client_assertion_type` belongs in the request.

## An app waits for a sign-in that finishes somewhere else

This is a security flaw even when sign-ins appear to succeed. It concerns any app that waits for the sign-in's result, such as a desktop, mobile or CLI app. The sign-in has to be completed on the device that runs that app. When it isn't, someone else can be signed in as your user.